**`.custom_id(id)` going in, `line.custom_id` coming out**

`.custom_id(id)` on `BatchCreateRequest::builder()` labels a request, and the Claude Message Batches API returns that same label on the request's result line, readable in the Anthropic Rust SDK as `line.custom_id`. Results can come back in any order, which makes this round trip the way to tell which output answers which request.

```rust
// when building
BatchCreateRequest::builder().custom_id("request-1").params(params).build()

// when reading
while let Some(line) = results.try_next().await? {
    let id = line.custom_id; // "request-1" for that request
}
```